**A short answer can follow long reasoning**

The fix for a tricky bug might take two sentences to state, while the reasoning behind it runs much longer. With thinking active on a Claude Messages API request, such as one to Claude Opus 5.6 using the setting below, a developer should allow for that reasoning when choosing the token limit:

```python
thinking={"type": "adaptive"}
```

The tokens spent reasoning draw on the same limit as the visible reply. That limit is the `max_tokens` parameter, and it needs space for both.